**Allowing some uses of a tool and blocking others in a Claude Code subagent**

Sometimes a Claude Code subagent needs a tool for certain operations but should be stopped from performing others with it, for instance running database queries through Bash while commands containing `DROP` or `DELETE` are refused. That kind of conditional rule calls for a check that inspects each operation before it runs. The feature that provides the check is the `PreToolUse` hook, which can be defined in the subagent's frontmatter and fires before the subagent uses a matching tool.